**Add sign-in before real users connect**

Anyone able to reach an MCP server that lacks sign-in can call its tools. This describes the single-tool `roll_dice` server written in JavaScript in the "Build your first MCP server for Claude" quickstart. The gap matters when the server is hosted at a public HTTPS URL for use on claude.ai, in the Claude desktop and mobile apps, or in Cowork. The missing piece is authentication for connectors, which must be in place before real users connect.